YAML frontmatter, in a Claude Code slash command file, is optional metadata placed between two `---` lines at the start of the Markdown file, ahead of the command prompt. It holds fields such as `description`, `allowed-tools`, `model` and `argument-hint`. According to the plugin-dev plugin's frontmatter reference, every field is optional, and a command works without any frontmatter at all.

```markdown
---
description: Brief description
allowed-tools: Read, Write
model: sonnet
argument-hint: [arg1] [arg2]
---

Command prompt content here...
```